**The `write:ip_allowlist` scope**

`write:ip_allowlist` is the scope an Admin API key needs to call the Claude API's Replace IP Allowlist endpoint in a Claude Enterprise organization. The key must be an organization-level Admin API key that carries this scope. With it, the caller can send `POST /v1/organizations/ip_allowlist` to overwrite the organization's list of allowed IP ranges. The endpoint is in beta, and Claude Console organizations have their own set of accepted credentials.